`agent_toolset_20260401`, the agent toolset in Claude Managed Agents (beta), has `always_allow` as its default permission policy in the API, and custom tools share that default. `always_allow` means that calls run without a check. The toolset's `default_config` field is optional, so this Python entry enables the toolset with the default policy:

```python
tools=[{"type": "agent_toolset_20260401"}]
```

Amazon Bedrock is the exception for the agent toolset. When a request there sends the toolset with no permission policy, it gets `auto`, or `always_ask` where `auto` isn't available.